A hotel group runs an agent that builds housekeeping rosters, with its scripts executing on the group's own servers. The developer wants two controls for the duty manager's back office: a view of the backlog and a way to end one job.

Claude Managed Agents supplies both for self-hosted environments, where a worker on your infrastructure claims work items from Anthropic's queue. `stats` reports on the environment's queue, and `stop` ends a single work item.

| Operation | SDK (`client.beta.environments.work.*`) | REST | CLI |
|---|---|---|---|
| Queue report | `stats(environment_id)` | `GET /v1/environments/{id}/work/stats` | `ant beta:environments:work stats` |
| End one item | `stop(work_id, environment_id=)` | `POST /v1/environments/{id}/work/{work_id}/stop` | `ant beta:environments:work stop` |

Both are control-plane calls under the `managed-agents-2026-04-01` beta header, and they authenticate with `x-api-key` instead of the environment key. The back-office server should make them, not the worker host, so that agent tool calls never see the organization-scoped key.